**Most of our staff need nothing special from the Claude for Office bootstrap endpoint. Am I right that I can send them back an empty object?**

You're right. An empty `{}` is a valid response from the bootstrap endpoint, the handler you host to give the add-in per-user JSON config at startup. It means "this user gets the org-wide config."

That follows from the general rule, which is to return a sparse response containing only the keys that differ from the manifest defaults. Every field in the body is optional, so there is no need to copy the whole manifest into each reply. One caution applies to keys you do send: `disabled_features` and `access_policies` replace the manifest's values for that user, so repeat org-wide entries inside them.